**Worked Example: One Client Meeting, Mapped to Partner Claims About Claude for Financial Advisors**

Suppose an advisor has a client meeting coming up and uses Claude for Financial Advisors, Anthropic's offering for advisory teams. Each stage below is matched to a statement quoted on Anthropic's product page.

1. **Gathering information.** If the firm uses SS&C Black Diamond Wealth Solutions, a partner statement says that connecting it with Claude lets advisors bring client and portfolio information into their workflows. The stated effects are reduced preparation time and advisors remaining in control.

2. **Checking the plan.** The advisor has a question about the household. Another partner says that with Claude brought together with Tamarac and MoneyGuide, certain elements of a household or a financial plan can be understood in the time it takes to ask.

3. **Looking at investments.** Vanguard says its integration with Claude expands access to Vanguard investment solutions, which frees advisors' time for more personalized service.

4. **Preparing and following up.** Orion says its plugin for Claude for Financial Advisors brings a firm's portfolio and CRM (customer relationship management) data into meeting prep, follow-up drafts and pipeline review. All three stay within the firm's existing permissions and controls, according to Orion.

Dynasty's statement speaks to who is in charge of such work. It says "Anthropic is the engine, Dynasty is the plane, and the advisor is always the pilot," and adds: "we are not giving advisors another dashboard, we are giving them their time back!"